An on-call engineer at a tutoring company gets paged: the service that listens for Zoom event notifications has gone quiet, and he doesn't know what to look at first.

The Webhooks 5-Minute Preflight Runbook in the Zoom plugin (in Anthropic's knowledge-work-plugins repository) sets an order. It starts with five confirmations:

1. Endpoint reachability
2. Signature verification
3. URL validation handling
4. Event subscription setup
5. Processing pattern

Three more parts follow: quick probes, a fast decision tree that links symptoms to likely causes, and a retry and idempotency guardrail. Following that sequence, he first confirms that Zoom can reach his HTTPS endpoint, and only afterward moves on to signatures, the validation challenge and the subscriptions. The runbook is intended as a pass to run before deep debugging.